A migration checklist at a meal-planning startup includes the item "rewrite helper-agent tool text." Before spending a day on it, the developer should find out whether Claude Fable 5.2 needs the change.

The description of a subagent tool, the tool the model calls to delegate work to another agent, should be changed only when Claude Fable 5.2 starts more subagents than the tasks call for. Even then, an earlier step comes first: review any lines in the system prompt, skills or agent files that tell the model to delegate.

A rewrite is most useful where the harness already invites delegation and subagents take a large share of token use. This startup's tool has a plain description and no other prompt asks for delegation, so it likely needs no new one. Any later edit to `tools` should apply to new conversations only.